Whether a resolution opens with "RESOLVED, THAT", "BE IT RESOLVED" or "RESOLVED" is settled by the company's own documents. The wording in the precedent consent or the seed documents decides it, and the same wording has to hold from the first resolution to the last, with no change of format inside a consent. Claude receives this rule, "Match the house language exactly", from the drafting notes of the `/written-consent` skill in Anthropic's claude-for-legal corporate-legal plugin.